A backend developer runs Claude Code on her laptop and several times a day wants to flip one setting without stepping through a menu. She also starts non-interactive runs from scripts and would like the same shortcut there.

Claude Code 2.1.181 (June 17, 2026) added a one-line form for this. Typing `/config key=value` at the prompt sets any setting directly. To turn thinking off, she would enter:

```
/config thinking=false
```

The release made this syntax work in interactive sessions, in print mode (`-p`) and in Remote Control. When she doesn't know what a key is called, `/config --help` lists every shorthand key available for `/config key=value`. That help option came two days later, in Claude Code 2.1.183 (June 19, 2026). Running `claude --version` shows whether her installation is recent enough for both.